A developer building a recipe assistant treats every successful reply from Claude as a finished answer. Most of the time that works, but now and then a recipe ends halfway through the ingredients, and once the app displayed nothing useful at all. She has started guessing at the cause by checking whether the text ends with a period.

The Claude API already reports the cause. A Messages response has a `stop_reason` field that says why the model stopped generating. It takes one of seven values: `end_turn`, `max_tokens`, `stop_sequence`, `tool_use`, `pause_turn`, `refusal` and `schema_enforcement_failed`. With the TypeScript SDK, she reads the field and branches on it in place of the punctuation check:

```typescript
const response = await client.messages.create({
  model: "claude-opus-5-6",
  max_tokens: 16000,
  messages: [{ role: "user", content: "Give me a lentil soup recipe." }],
});
console.log(response.stop_reason);
```